**Which conversation broke, and on which turn?**

Answering that question for an app on Claude Fable 5.1 depends on what was written down for every call to the Claude API. Each log line needs the id of the conversation and the index of the turn, plus a count of the thinking blocks sent back in that call. It also needs the request id and HTTP status, with the message text for any 400. These fields form the core of preserved-thinking telemetry, which tracks whether replayed thinking blocks still match their conversation. Test probes and live traffic both should collect them.